# Worked example: reading a List Service Accounts response

An administrator calls `GET /v1/organizations/service_accounts`, the endpoint in the Claude API's beta organization API that lists the service accounts of the caller's own organization. The call is authorized with an `org:admin` OAuth access token, as Admin API keys are not accepted. The example 200 response is:

```json
{
  "data": [
    {
      "id": "svac_01SDCCSbTxrXDpWc1phhtcfK",
      "archived_at": "2019-12-27T18:11:19.117Z",
      "archived_by_actor_id": "archived_by_actor_id",
      "created_at": "2024-10-30T23:58:27.427722Z",
      "created_by_actor_id": "created_by_actor_id",
      "description": "description",
      "name": "ci-deploy-bot",
      "organization_role": "admin",
      "type": "service_account",
      "updated_at": "2024-10-30T23:58:27.427722Z",
      "updated_by_actor_id": "updated_by_actor_id"
    }
  ],
  "next_page": "next_page"
}
```

The `data` array contains a single service account here. Its `type` is `"service_account"`, and its `id`, `svac_01SDCCSbTxrXDpWc1phhtcfK`, begins with `svac_`. The account is named `"ci-deploy-bot"` and has the `organization_role` `"admin"`.

The object shows eleven fields in total. Five of them describe the account: `id`, `type`, `name`, `description` and `organization_role`. The other six form three pairs of a timestamp and an actor ID: `created_at` with `created_by_actor_id`, `updated_at` with `updated_by_actor_id`, and `archived_at` with `archived_by_actor_id`.

Beside `data` sits `next_page`, which is a string in this example. A string is a cursor to pass as the `page` query parameter on the next request. A null value would mean that the list is complete.